A student journalist is writing a profile of companies started by people still in college, and she wants an example where the founder's own campus experience shaped the product.

Pensive fits her brief. Yoonseok Yang, co-founder of Pensive, started the company during his undergraduate years at UC Berkeley, after experiencing the limits of a large university firsthand. In Pensive's Claude case study he explained the problem this way: “UC Berkeley is a huge public school where the student-to-teaching assistant ratio and support are limited compared to private or smaller schools.” That experience showed how hard it is for students to get personalized help in large educational settings. Pensive now uses Claude to build AI teaching assistants for higher education, so her profile can trace the product back to Yang's undergraduate years at Berkeley.